The Rula Connector for Claude, which helps users find a mental health provider who takes their insurance, provides five tools. Its Claude marketplace listing names them as `get_provider`, `get_provider_slots`, `list_accepted_insurances`, `search_providers` and `start_booking`. The same listing describes searching by specialty and insurance carrier and browsing licensed providers, and it warns that the connector is not for use in emergencies.